**How to work through the approvals in a review-reputation report**

These steps follow the worked example of the review-reputation skill, part of the small-business plugin in Anthropic's knowledge-work-plugins repository. The sample business is Okonkwo Mechanical, and its owner is Ray Okonkwo.

1. **Read the themes.** Every theme has a signal count and word-for-word customer quotes labeled with source and date, and with stars for reviews, as in "Great install, terrible scheduling. Two reschedules." — [Yelp, 3★, Jul 2]. Praise is listed along with complaints, which lets an owner see whether a lower rating stems from the work or from things like waiting and scheduling.

2. **Take the unanswered reviews oldest first.** The example has three, all on Google: three stars on Jun 18, one star on Jul 12 and five stars on Jul 20. The five-star review gets a draft too:

```
Draft reply:
  Thanks — I'll pass that to Marcus. He mentioned that crawlspace. Give us
  a shout when it's time for the fall check. — Ray

Post this, edit it, or skip it?
```

3. **Decide on each reply separately.** Drafts are written in the owner's voice, and Ray approves all three, one at a time.

4. **Replace vague claims with what really changed.** Before approving the Jul 12 reply, Ray swaps "we've changed how we order parts" for "we now order the part before the tech leaves." His correction goes into the voice profile notes.

5. **Say what a win-back may offer.** For customers who have gone quiet, the skill asks before drafting whether the owner wants something like a discount or a free check-up, a straight personal note with no offer, or a call from the owner. In the example nothing is drafted until Ray says so, and nothing sends until he approves each message.